**Architecture decision record: automating supplier order lookups**

*Context.* Our purchasing staff check order status in two places: a supplier's web portal and an older desktop program. Neither exposes a programmatic interface, so there is nothing for ordinary integration code to call. The browser and computer toolsets in Anthropic's Python and TypeScript SDKs, both in beta, address this case: a Claude agent operates the application itself, in a web browser or on a desktop.

*Decision 1: match the tool to the surface.* The portal goes to the browser toolset, which runs the browser use tool. With it, Claude navigates to webpages, reads them and interacts with them. The desktop program goes to the computer toolset, which runs the computer use tool. There Claude receives screenshots of the desktop and works with the mouse and keyboard.

*Decision 2: adopt a provider's driver.* A driver is the component that operates the browser or desktop, and we must supply it. We will evaluate providers' drivers first, because an agent built on one takes a few lines of code. Writing our own, with a browser automation library such as Playwright, is an advanced case and stays in reserve for the situation where no provider's driver fits.

*Decision 3: keep the platform open.* The prototype calls the Claude API. The toolsets are also in beta on these platforms:

- Amazon Bedrock
- Claude Platform on AWS
- Microsoft Foundry
- Claude Models on Google Cloud (Anthropic managed)
- Claude Models on Google Cloud (Google managed)

*Consequences.* If we move to one of those platforms, the code creates that platform's SDK client instead of the client that calls the Claude API. We will therefore construct the client in a single function.